Claude Fable 5.1 run at `high` effort held a clear margin over both smaller models in Anthropic's November 3, 2026, measurement on DeepResearch Bench II, a benchmark of research tasks scored against expert-derived rubrics. It finished 2.8 points above Claude Opus 5.5 at `medium`, with a 95% interval of 1.4 to 4.3, and 5.2 points above Claude Sonnet 5.5 at `high`, with an interval of 4.0 to 6.5. These task-by-task differences hold for the 44 tasks that every setting answered and the judge fully graded, not for all 50.